**Should I enable all the optional browser members up front, just in case?**

*I'd rather configure Claude's browser tool once and forget about it.*

No. In the Claude API's browser use tool, four member tools are off by default: `javascript_exec`, `file_upload`, `read_console` and `read_network`. Turn one on only when your executor, the code that carries out Claude's browser actions, implements it and the task needs it. The switch is the `configs` map on the toolset entry. A task that inspects network traffic might use:

```json
{"type": "browser_toolset_20260801", "configs": {"read_network": {"enabled": true}}}
```

Treat `javascript_exec` with extra care. It runs with the page's full privileges, so use it only in sessions that hold no credentials.